April 2026 and May 2026 are the two full deprecation dates that the Zoom plugin's phone skill lists for Zoom Phone's v1 call log interfaces. The plugin, a partner-built Claude plugin, presents them in its deprecation notes as a timeline extracted from the docs. The earlier date, April 2026, belongs to the legacy Call Logs API (v1), and the later one, May 2026, belongs to the legacy Call Log webhooks (v1).